# Design note: switch or fail when Agent Platform rejects a model

When Google Cloud's Agent Platform (formerly Vertex AI) rejects a session's model as unavailable in the project or region, Claude Code either switches models or lets the request fail. How the model was chosen largely decides which.

**Explicit choices fail.** With no fallback model chain configured, the request fails in cases such as these:

- The session runs on a pinned model.
- It remains on the specific Sonnet or Opus version it was started on, for example with `--model`.
- The last `/model` selection in the session was a specific non-default Sonnet or Opus version, such as Opus 4.8.
- No model that Claude Code tries is available. Auto mode narrows the options, since Claude Code then switches only to a model auto mode supports on Agent Platform.

**What counts as specific at launch.** Compare two commands:

```bash
claude --model claude-opus-4-8
claude --model opus
```

The first pins the `opus` alias to Opus 4.8 for the session, unless that alias was already pinned, in which case it keeps its version. It also skips the startup check for the default being replaced. The second is an alias and doesn't act as a pin; neither does an unrecognized model ID.

**Forcing failure.** A team that never wants an automatic switch sets:

```bash
export CLAUDE_CODE_DISABLE_MODEL_ACCESS_FALLBACK=1
```

Any configured fallback model chain has to be removed as well, because Claude Code still moves to that fallback with the variable set.

**Recovery by hand.** After a failure caused by an unavailable model, the user opens `/model`, highlights one that the project and region offer, and presses `s`, which switches the current session.